**401 "Authentication failed" after our tenant changed its token policy**

*Our AKS pods used Entra Workload Identity to reach the Claude API without trouble. An admin added a token-lifetime policy, and now the exchange returns a 401 with no detail.*

Check the lifetime of the Entra token. A tenant token-lifetime policy or Continuous Access Evaluation (CAE) can extend a `client_credentials` token beyond its default 60 to 90 minutes. Decode the token and subtract `iat` from `exp`. When the result exceeds the 7,500 seconds that the wizard set on your Anthropic federation issuer, exchanges fail with the opaque `401` `authentication_error` and the message `Authentication failed`. To fix it, go to the **Issuers** tab of the Workload identity page in the Claude Console, edit the issuer, and raise `max_jwt_lifetime_seconds` to match the token.